Since a request in a Claude API Message Batch can come back `'errored'`, `'canceled'` or `'expired'`, PHP code confirms success before it touches the generated message. The check compares `$entry->result->type` with `'succeeded'`. For entries that pass, the PHP SDK exposes the message at `$entry->result->message`, so the stop reason is `$entry->result->message->stopReason`.

```php
foreach ($client->messages->batches->resultsStream($batch->id) as $entry) {
    if ($entry->result->type !== 'succeeded') {
        continue;
    }
    $message = $entry->result->message;
    echo $entry->customID, ': ', $message->stopReason, "\n";
}
```